**My understanding is that Claude can get a notetaker into my Google Meet through Meeting.ai, but only if I have a subscription. Have I got that right?**

Yes, both parts are correct. Through the Meeting.ai connector, you can ask Claude to dispatch the Meeting.ai notetaker to an online meeting, where it takes notes. The Claude marketplace listing gives this sample request: "Send the Meeting.ai notetaker to my Google Meet and take notes". The same listing attaches a condition, which is that sending the notetaker to an online meeting requires a subscription plan. You also need to have connected Claude to your Meeting.ai account before making the request.